**When you can't open the Claude Console from Google Cloud**

Someone setting up Claude Desktop on 3P (third-party inference) for Claude Models on Google Cloud (Anthropic managed) may find that they can't open the Claude Console from Google Cloud. Access depends on holding a role such as `roles/claude.admin`. In that case, a colleague who has the role can open the Console, look under **Settings > Workspaces**, and pass along the value that the connection needs: the Claude workspace ID.